Output from any of the certificate authority (CA) fingerprint commands for a Claude Enterprise MCP tunnel has one format: the SHA-256 fingerprint of the CA certificate, written as 64 hexadecimal characters in lowercase with the colons removed. Compare it with the CAs under **Certificates** on the tunnel's page. The Docker Compose command (release 3.0.0 or later) shows the ending that all of them share:

```bash
sudo cat data/ca.crt | openssl x509 -noout -fingerprint -sha256 | cut -d= -f2 | tr -d : | tr A-F a-f
```